**Two of our services stream the same strict tool, and they behave differently. One gets arguments piece by piece, and the other gets silence and then everything. Is one misconfigured?**

Both patterns are normal for strict tool use (`strict: true`) on the Claude API. A streamed strict tool's input can arrive one parameter at a time, or all at once when the call ends.

Compare what the two services send. The whole call arrives at the end in requests that have a JSON output format, and also in requests that Inference hooks govern. Those two are examples rather than a complete list, so avoid predicting the pattern from the request. Plan for both: write the client so that it handles input spread across the call as well as input delivered in one piece at the end.